**Using a freshly added skill without restarting**

Omar writes skills for his team and used to quit Claude Code every time he added one, just so it would be picked up. He also had a startup script that installed shared skills, and he opened a second session before expecting them to work.

Claude Code 2.1.152 (May 27, 2026) covered both cases. It added the `/reload-skills` command, which re-scans skill directories without restarting the session. Omar types it after adding a skill by hand:

```
/reload-skills
```

For the startup script, the same release let `SessionStart` hooks, the hooks that run when a session starts, return `reloadSkills: true`. That return value re-scans the skill directories, so skills installed by the hook become available in the same session.